# Code review: adding a project output style for Claude Code

**Change under review:** a new file, `.claude/output-styles/diagrams.md`, at the repository root. It defines a custom Claude Code output style, a Markdown file whose instructions shape Claude's responses for a session. The team wants diagram-led explanations during normal coding work.

```markdown
---
description: Lead every explanation with a diagram
---

When explaining code, architecture, or data flow, start with a Mermaid diagram showing the structure, then explain in prose.
```

**Comment 1: structure.** The layout is right, with frontmatter for metadata first and the instructions for Claude after it.

**Comment 2: naming.** No `name` is set, so the style is named after its file. The ticket calls it "Diagrams first", so please put that in the frontmatter.

**Comment 3: coding instructions (blocking).** This style changes only how Claude communicates, and we still want it coding the same way. That calls for `keep-coding-instructions: true`, which retains Claude Code's software engineering instructions. Leaving the field out is for styles in which Claude won't do software engineering.

**Comment 4: name collisions.** Claude Code loads each `.claude/output-styles/` directory from the working directory up to the repository root. If a subdirectory later defines a style with this name, someone working in that subdirectory gets that version, because the closest definition wins.

**Suggested revision:**

```markdown
---
name: Diagrams first
description: Lead every explanation with a diagram
keep-coding-instructions: true
---

When explaining code, architecture, or data flow, start with a Mermaid diagram showing the structure, then explain in prose.
```

**Aside:** on Claude Code v2.1.261 or later, the VS Code extension's **Output styles** menu can create a style file without writing it by hand.